Anthropic's synthesize-research skill (product-management plugin, GitHub repository anthropics/knowledge-work-plugins) ranks behavioral observations above stated preferences as evidence, on the grounds that what people do often differs from what they say they want. If an interview participant says "I want feature X" while their workflow shows they never use similar features, the skill tells Claude to note the contradiction. Claude is also told to look for revealed preferences, the ones that show up in actual behavior.